**Restore options in Claude Code's rewind menu**

The rewind menu in Claude Code, opened by double-tapping Escape on an empty prompt, offers three restore options for returning to a checkpoint (every user prompt creates one):

- "Restore code and conversation" rolls back both together.
- "Restore conversation" rolls back just the chat.
- "Restore code" rolls back just the files.

The same menu also contains two summarize options alongside these three.